**A support engineer assumed one of our per-customer roles on Claude Platform on AWS and couldn't open the Claude Console. The role allows `aws-external-anthropic:*` on that customer's workspace ARN, plus `CallWithBearerToken` on `*`. Did we break something?**

Nothing is broken: that isolation policy includes no console access. Opening the Claude Console takes the `AssumeConsole` action, which does not bind to a workspace ARN. A wildcard whose `Resource` is a single workspace ARN therefore never covers it. The other statement names only `CallWithBearerToken`, the action for API key authentication, so it doesn't help either.

Resist the urge to patch the customer role by adding the action. A role limited to one workspace should not have `AssumeConsole`.